The network team at a furniture retailer sends Dana, who manages the company's Claude account, a short ticket: "Need the unique identifier for our organization so we can allow it on the proxy." She has never had to look it up.

The team is setting up Tenant Restrictions, which let a corporate network admit only approved Claude organizations, and the `anthropic-allowed-org-ids` header needs the organization UUID. Where Dana finds it depends on the account type. Members of Enterprise plans have two options: open Settings > Account and look for Organization ID, or open Organization settings > Organization and access and scroll to the bottom of the page, where Organization ID also appears. Members of Console organizations find it in Settings > Organization. If the retailer uses or is setting up Centralized Management, Dana should send the parent organization ID too.